Two kinds of traffic arise when an application uses Claude Managed Agents: the calls the application makes to the Managed Agents API, and the model calls the agent makes inside its loop. Only the first kind can be intercepted from an Anthropic SDK client. The interception hook, called SDK middleware, wraps requests that the client itself sends, and the agent's in-loop model calls are invisible to it. An annotation or log line added there applies to your API calls alone. This pairing is a beta feature on Claude Platform on AWS, the Claude API and Claude Models on Google Cloud (Anthropic managed).